**Q: Calling Claude Opus 4.6 with no `thinking` parameter. On or off? And can I disable thinking on any model I like?**

Off. In the Claude API, the default depends on the model. Claude 5 and later models and Claude Mythos Preview think when `thinking` is omitted, and every other model, Claude Opus 4.6 included, runs with thinking off. To get adaptive thinking on Claude Opus 4.6, where Claude decides when and how much to reason, send `thinking: {type: "adaptive"}`.

As for disabling it, don't assume that works everywhere. Whether you can turn thinking off, and at which effort levels, varies from model to model, so check the thinking types supported by the specific model you call.